Claude Data, formerly Claude Dashboards, gained six additions in its general availability release, according to Anthropic's Claude changelog: data stories, certified queries, live sharing, design systems, caching, and tracked changes. Two of the six came out in beta, namely certified queries, which a data team marks as the ones everyone should use, and live sharing, which shows colleagues up-to-date numbers in a shared dashboard.